# Troubleshooting MCP task clients: cancellation and subscriptions

These entries cover clients of the Model Context Protocol (MCP) Tasks Extension, in which a server returns a task handle for a tool call. They reflect SEP-2663 (Final, created 2026-04-27) as accepted; the current specification is authoritative for later changes.

**The task still shows `working` after `tasks/cancel` was acknowledged.**
This is permitted, because cancellation is processed with eventual consistency. A non-terminal status MAY persist after the acknowledgement, and work that finished first MAY leave the task in a terminal status other than `cancelled`.

**The client hangs while waiting for `cancelled`.**
Remove the wait. No further `tasks/get` poll is needed after cancelling. From the moment it sends `tasks/cancel`, the client MAY discard everything it stored for the task, including its record of which `inputRequests` keys (identifiers of the server's requests for input) it already answered.

**Subscribing fails with code `-32021`.**
The client asked for task status notifications without declaring the `io.modelcontextprotocol/tasks` extension capability. In that case the server MUST return a JSON-RPC error specifying what is missing. The SEP's example uses MISSING_REQUIRED_CLIENT_CAPABILITY:

```json
{
  "jsonrpc": "2.0",
  "id": 12,
  "error": {
    "code": -32021,
    "message": "Missing required client capability",
    "data": {
      "requiredCapabilities": {
        "extensions": {
          "io.modelcontextprotocol/tasks": {}
        }
      }
    }
  }
}
```

Declare the capability and retry. The `message` wording is non-normative, so client logic should not match on that string.

**No progress or message notifications arrive for a task.**
None should. A server MUST NOT send `notifications/progress` or `notifications/message` on a task's `subscriptions/listen` stream, and SEP-2663 does not support either one for tasks in general.